**I want a Zoom meeting shown inside my own website. I opened my page in a regular browser and the Zoom Apps APIs are missing. What am I doing wrong?**

You are likely using the wrong SDK or runtime. The Zoom Apps SDK 5-Minute Preflight Runbook, in the partner-built Zoom plugin of the anthropics/knowledge-work-plugins repository, gives that diagnosis for anyone debugging "missing Zoom Apps APIs" in a standalone browser page.

The runbook separates the two SDKs by where things run. The Zoom Apps SDK is for apps that run inside Zoom client contexts. The Zoom Meeting SDK is for embedding Zoom meeting UI into your own website or app. Putting a meeting on your site is the Meeting SDK's use case.